An update to an Enterprise Frontier Safeguards (EFS) storage stack is the original CloudFormation deploy command run again, `--parameter-overrides` part included. Any parameter left out holds on to its old value, even when the template file has another. Two cautions apply. A wrong `RoleDigest` (the 20 characters behind the role names) is corrected before "Test setup" has passed by deleting the stack and its unused bucket and deploying afresh. Later on, a change to `BucketName`, `OrganizationId` or `UserProfileId` cuts off Anthropic's access to that bucket.